**Q: After my agent writes or deletes a project doc, what fields can I check in the result? I'm logging `Projects` tool calls from the TypeScript Agent SDK.**

The two methods return different variants of `ProjectsOutput`. A `project_write` result includes the doc's `path`, its `doc_uuid` and a `replaced` boolean, and it may add `present_to_user` and `local_path`. A `project_delete` result is smaller, with `path` and a `deleted` boolean.

```typescript
| {
    method: "project_write";
    notice?: string;
    path: string;
    doc_uuid: string;
    replaced: boolean;
    present_to_user?: boolean;
    local_path?: string;
  }
| {
    method: "project_delete";
    notice?: string;
    path: string;
    deleted: boolean;
  }
```

For your log, `path` is present in both cases, while `doc_uuid` appears on writes and not on deletes. Either variant from the `Projects` tool can also carry a `notice` string.